**I build internal BI tools, and my worry with natural-language analytics is wrong numbers. How does L'Oréal's Claude setup deal with accuracy, and what data does it run on?**

L'Oréal handles accuracy risk through architecture. As described in Anthropic's "The Enterprise AI Transformation Guide for Retail," its multi-agent system mitigates accuracy risks by routing specific query types to purpose-built agents, such as those for calculations, product master data and geography master data. Claude's role is to manage the overall workflow and synthesize the results. For data, the system queries L'Oréal's Beauty Tech Data Platform in natural language, and it manages user identity and access controls while doing so.